Wei connects another application to Claude Code's tools and runs a lengthy build through it. The build prints nothing for minutes, the client looks frozen, and an idle timeout cuts the call off. Claude Code 2.1.271 improved the command behind this setup:

```
claude mcp serve
```

A tool call that is still running now sends a progress update every 30 seconds. That regular signal does two jobs. The client can show that the call is still running, and idle timeouts no longer abort a long command merely because it produces no output. For Wei, the silent build can keep going while the client receives an update twice a minute.